At a hotel booking company, internal services accept one another's calls without checks, on the theory that anything inside the network is friendly. A platform architect worries about what happens once an intruder lands on just one machine.

The approach he needs is zero trust architecture, which Anthropic recommends in "Preparing your security program for AI-accelerated offense." It means authenticating and authorizing every request between services as if it came from the internet. Anthropic places it among the ways to design for breach: attackers will try to get a foothold somewhere, so what they can reach from there has to be limited.

He does not have to convert everything at once. Anthropic names two references that both provide staged adoption paths, CISA's Zero Trust Maturity Model and the NCSC's zero trust principles, and it notes that full zero trust is a multi-year program.